Marcus runs IT for a publishing house. Claude already reaches the catalogue service at one hostname, and he wants the stored login to cover a second hostname too. He sends an update with only the longer host list and gets HTTP 400.

The stored login is a Claude Tag Bundle credential, a secret that a Bundle holds for an outside service, managed through the beta Claude Tag API. The value of `error.details.error_code` is `credential_auth_required`. This error describes an update that leaves the secret out while doing one of two things: letting the credential match a request that it did not match before, or changing a setting in `auth`, the field that defines how the credential authenticates. A new host falls under the first case. Marcus must send the secret with the update, and he needs his own copy, because no response returns it.